Months ago, a backend developer named Kofi had Claude subscribe to a long-running pull request from a Slack thread. The thread went silent, and so did Claude's updates. No alert or message explained why.

One possible cause on the Enterprise plan is **Retention period for Claude Tag sessions**, which can delete Claude Tag sessions that have been inactive longer than the organization's chosen period of 30 days or more. If a deleted session was still following another channel, subscribed to a pull request, or watching a published page, that activity can stop without notice.

Kofi can ask an Owner or Claude Tag admin to check the saved period on the **Retention policy** row in **Organization settings > Claude Tag**. A deleted session can't be recovered, so if his is gone, the old subscription can't be restored from it.